A refusal can be the final result even though another model was expected to step in. One cause on the Claude Messages API is a schema on the request: with structured outputs or with strict tool use, the app may get the refusal and no additional attempt on a fallback model. This limit applies to server-side fallback, the beta feature that is requested through `fallbacks` and the `server-side-fallback-2026-07-01` beta header.